An author who wants to confirm that a skill's `SKILL.md` frontmatter is valid and that it follows all Agent Skills naming conventions can check both with one command. For a skill stored in the folder `my-skill`, it looks like this:

```bash
skills-ref validate ./my-skill
```

The tool behind it is the `skills-ref` reference library, available at https://github.com/agentskills/agentskills/tree/main/skills-ref.